After a merger, a procurement manager has to close one of two Claude Enterprise agreements. A colleague from another company told her that cancelling is done in Organization settings > Billing, so she plans to ask an owner to do it there.

That route is for self-serve Enterprise plans, where an Owner or Primary Owner cancels the plan. Her agreement is a sales-assisted Enterprise plan, and for that type cancellation is a conversation with Anthropic. She reaches out to the organization's Anthropic Contact, or to the Anthropic Sales team at claude.com/contact-sales, to discuss ending the plan.